**Q: I read that you get the data retention exemption by marking an organization Internal use in the portal. Does that work on AWS and Google Cloud too?**

Marking it yourself is the Claude Platform flow. On Claude Platform on AWS and on Claude Models on Google Cloud (Anthropic managed), the Verification Portal doesn't ask how your organization is used. After your Enterprise Frontier Safeguards (EFS) application is approved, ask your account team or Anthropic support to set the organization's use.

Once an eligible organization is set to internal use, it gets the exemption. It can then use supported Covered Models, the models that require data retention, under Legacy zero data retention (Legacy ZDR). The organization must already have Legacy ZDR and can't have HIPAA readiness turned on.